Zocks, a Claude marketplace listing that connects Claude to financial advisors' client data, names three AI results tools. All of them start with the prefix `ai_results`:

```
ai_results_list_results
ai_results_get_ai_result
ai_results_get_agent_result
```

One name uses `list` with the plural "results". The remaining two use `get`, and they differ in their endings, `ai_result` for one and `agent_result` for the other.